Marta is on call and has a log line containing several identifiers from a memory reorganization job run through the Claude API. She isn't sure which one to put in the URL to look the job up.

The job is a dream, an asynchronous job in the Claude Dreams API (research preview) that reads a memory store and past sessions and writes a reorganized version of the store. The Get a Dream endpoint, `GET /v1/dreams/{dream_id}`, has one path parameter, `dream_id`. It is a string holding the dream's own ID, which has the form `drm_...`. Marta looks for the value beginning with `drm_`, stores it in `DREAM_ID` and runs:

```bash
curl https://api.anthropic.com/v1/dreams/$DREAM_ID \
    -H 'anthropic-version: 2026-10-21' \
    -H 'anthropic-beta: dreaming-2026-04-21' \
    -H "Authorization: Bearer $ANTHROPIC_API_KEY"
```

The response gives her the dream's status, output memory store and token usage.